A sheet-music service must delete one session volume to get its host working again, yet that volume holds a few finished scores worth keeping. The developer's usual trick, copying files out through a container, keeps failing.

On a Docker Compose install of self-hosted Claude Managed Agents, copying through a container fails when the disk is full. On Linux, read the volume's files directly and write the archive to a different disk, after stopping the session's container:

```bash
(umask 077 && sudo tar \
  -C "$(docker volume inspect -f '{{.Mountpoint}}' <volume-name>)" \
  -cf - . > <file-on-another-disk>)
```

The inner command finds where Docker keeps the volume, and `tar` packs everything in it. Check the copy, then free the space:

```bash
docker volume rm <volume-name>
```

This command permanently deletes the volume's files, so any score that isn't in the archive is gone afterward.